**Q: I help run our company's Claude account. Can we disable spoken conversations for everyone, and would that take away dictation too?**

Yes to the first part, no to the second. On Claude Team and Enterprise plans, an Owner or Primary Owner can turn off voice mode, the two-way spoken conversation feature, for the organization. The control is in Organization settings > Capabilities.

That switch has one further effect: it also turns off voice calls in Claude Code. Dictation, which converts speech to text for entering prompts, is not turned off by it, and neither is read aloud. If you don't hold the Owner or Primary Owner role, ask someone who does to make the change.